A backend developer evaluating multi-agent setups looks through a notebook for the orchestration code and can't find a hand-written pipeline. He wants to know who decides the steps and how to see them afterward. In the knowledge-wiki quickstart of anthropics/claude-quickstarts, the build is one Managed Agents session running one dynamic workflow. A single message states the goal and names the agents, and the lead agent writes the workflow from that message. To see the result, he goes to the notebook's "Check what ran" step, which comes after the run. There the notebook asks the lead agent to print the workflow it wrote and sets that printout beside the platform's records. The printout is the lead agent's own account, so the records take precedence if the two differ.